**`session.deleted` and `session.usage` (Managed Agents on Amazon Bedrock, beta)**

`session.deleted` is emitted when a Managed Agents session has been deleted. It terminates any active event stream, and the session emits nothing afterwards; its `processed_at` gives the deletion time. `session.usage` has a different job: it is a periodic snapshot of how much the session has used in total so far, together with its tracked list cost.